**Q: The eval run finished and the chat shows only a one-line result plus a path. Where are the per-case scores?**

Open the `report.html` file at that path. In the `/claude-api build-eval` workflow of the `claude-api` skill, that report is where you view the individual cases, the prompts and the per-case scores of the eval for your Claude app.

The short chat message is deliberate. The workflow prefers to give the `report.html` path and a one-line headline instead of listing every case in the conversation. It calls out one or two specific cases in chat only when there is a reason for you to look at those first.